**Is `stop_details` limited to the newest Claude models?**

*My app routes traffic across several Claude models through the Messages API. I'd like to count refusals by category on a dashboard, but I figured only recent models report a category. Do I need per-model handling?*

No. A Messages API response whose `stop_reason` is `"refusal"` also includes a `stop_details` object, and this holds on every model. That object identifies the policy category that triggered the refusal, which is the value your dashboard needs. One code path works for all the models you route to: check whether `stop_reason` equals `"refusal"`, and when it does, read the category from `stop_details`.